**I just want to remove one pending invite from my terminal without writing a program. What would the curl command for the Claude API look like, and how do I pass my key?**

Put the invite's ID in `INVITE_ID` and your API key in `ANTHROPIC_API_KEY`, then call the Delete Invite endpoint:

```bash
curl https://api.anthropic.com/v1/organizations/invites/$INVITE_ID \
    -X DELETE \
    -H 'anthropic-version: 2026-10-21' \
    -H "Authorization: Bearer $ANTHROPIC_API_KEY"
```

`-X DELETE` sets the HTTP method, and the invite ID is the last segment of the URL. The key travels as a bearer token in the `Authorization` header. The `anthropic-version` header is optional on this endpoint; here it is set to `2026-10-21`.